A grant-writing platform meets PDFs in three places: users drag files in from their laptops, funders publish guidelines at web addresses, and the team keeps a library of templates it uses often. The developer expects to funnel all three into one format before asking Claude for sourced answers.

Claude API citations, which return the passages behind each claim, accept a PDF in three ways: as base64-encoded data, as a URL, or by the `file_id` of a Files API upload. The `source` of the `document` block has type `base64`, `url`, or `file` respectively.

Dragged-in files can go as base64, funder guidelines by URL, and templates by `file_id`. Whichever route is used, the block includes `"citations": {"enabled": true}`, and the API extracts the PDF's text and chunks it into sentences.